**Q: During an `org:admin` sign-in with the `ant` CLI, I ran `unset ANTHROPIC_API_KEY` and exported `ANTHROPIC_AUTH_TOKEN`. Did I break my environment everywhere, and how do I get it back?**

Those two commands changed environment variables only in the shell where you typed them. They belong to the sign-in that gets a token for managing a Claude Console organization, and you can reverse them in either of two ways.

The simplest is to close that shell.

If you want to keep working in it, remove the token variable:

```bash
unset ANTHROPIC_AUTH_TOKEN
```

Then set `ANTHROPIC_API_KEY` again if you use it. The CLI's active profile is a separate matter: the sign-in changed it for your other shells too, so it needs its own cleanup.